A platform engineer inherits an old script that turns Confluence page markup into another format with one request, and it no longer works. The script calls `/contentbody/convert/{to}`. According to the confluence plugin's API reference in Anthropic's claude-tag-plugins repository, that synchronous endpoint was removed in April 2025, and only the asynchronous form remains.

The replacement is the v1 endpoint `POST /rest/api/contentbody/convert/async/{to}`, where `{to}` is the target body format. The request body names the current `representation` (`atlas_doc_format`, `storage` or `editor`) and carries the `value`:

```
POST /rest/api/contentbody/convert/async/view
{"representation":"storage","value":"<p>Heads up.</p>"}
```

The response holds a job identifier, not the converted text:

```
{"asyncId":"..."}
```

She therefore has to add a second step that polls `GET /rest/api/contentbody/convert/async/{id}` until the result is ready.